**`.anthropic-memory-store` as a precondition for sync**

`.anthropic-memory-store` has to be present and unmodified for a memory store directory to sync in self-hosted Claude Managed Agents. Every store directory under `/mnt/memory/` holds this marker file, for example `/mnt/memory/user-preferences/.anthropic-memory-store`. `EnvironmentWorker`, the worker in the Python, TypeScript and Go SDKs, won't sync a directory whose marker is missing or altered. The file should never be deleted or edited.